December 2, 2026 is the deadline that Anthropic's claude-for-legal product-legal plugin records for a set of EU AI transparency duties. Its currency watch file, last verified on 2026-05-10, explains that the timeline was shortened, with the grace period moving to 3 months per the Digital Omnibus. The duties concerned are the transparency obligations of the EU AI Act.